**Breezing: crypto accounting through a Claude connector**

Breezing is crypto accounting software intended for accountants, finance teams and Web3 businesses. It appears in the Claude marketplace as a connector, an integration that lets Claude work with an outside service, and its stated purpose there is to categorize, reconcile and book crypto in a ledger.

The software covers the path from raw crypto activity to accounting entries. According to its marketplace listing, Breezing imports transactions from more than 70 blockchains and exchanges. It prices those transactions in the user's base currency, meaning the currency in which the books are kept, and it computes cost basis and net gain or loss. It then books journals, the entries recorded in an accounting ledger, to one of three platforms: Xero, QuickBooks Online and Bexio.

The connector gives Claude the same Public API that a team uses behind the Breezing dashboard. With it, Claude can list eight kinds of records: companies, wallets, transactions, balances, contacts, rules, reports and tasks. An accountant who wants to see the wallets or balances held in Breezing can therefore ask Claude for them.

Seeing a wallet through this connector carries no control over the assets in it. The listing states that the connector cannot move funds, and it explains why in terms of how Breezing obtains its data. Blockchain and exchange data is read through public addresses and read-only exchange keys. Breezing has no ability to sign transactions or to transfer assets, so the import from blockchains and exchanges is a reading operation only.